**Q: The Canopy header has a bell icon, so notifications are a working feature in the spec, aren't they?**

No. The Canopy build plan in Anthropic's archived `riv2025-long-horizon-coding-agent-demo` repository lists the notifications bell only as a placeholder for a future feature.

The top navigation is a fixed 56px header that stays sticky on scroll, in forest green (#1B4332) with white text. On the left are the "Canopy" logo with a leaf icon, which links home, and a global search input that Cmd+K focuses. The center holds the project selector dropdown and the "+ Create" button, which opens the issue create modal. The right side has a saved searches icon, the bell, and a user avatar dropdown with profile, settings, theme toggle and logout.